When a Claude Messages API response contains a `tool_use` block, which is the content block representing the model's use of a tool, and its name is `memory`, it refers to the memory tool. That name comes from the tool's declaration in the request's `tools` array. The declaration pairs the name with a versioned type string, `memory_20250818`:

```json
{
  "type": "memory_20250818",
  "name": "memory"
}
```